Porting an old payroll codebase to a new language, a consultancy wants each large module rewritten in a single response, some of them near 250,000 tokens. An engineer has heard that batch jobs allow longer answers and plans to switch that on for Claude Fable 5.

The option exists, but not for this model. Claude Fable 5's max output is 128K tokens, the synchronous Messages API limit. The `output-300k-2026-03-24` beta header raises output to as much as 300k tokens on the Message Batches API, and only these models support it:

- Claude Opus 5.5, Opus 5, Opus 4.8, Opus 4.7 and Opus 4.6
- Claude Sonnet 5.5, Sonnet 5 and Sonnet 4.6
- Claude Haiku 5.5

The consultancy can either split modules so that each Claude Fable 5 response stays within 128K tokens, or submit batches to a listed model with the beta header.